Adding a service account to a workspace where it is already an explicit member overwrites its role: whatever `workspace_role` the new request carries takes the place of the earlier one. A repeated call with a different value therefore changes the service account's role in that workspace. This replacement behavior belongs to Create Service Account Workspace Member, the beta Claude API endpoint at `POST /v1/organizations/workspaces/{workspace_id}/service_accounts`.